A graduate student shows her adviser three side-by-side charts of poll results, and the adviser asks why a small shift looks huge in one, how firm the estimates are, and what the numbers measure. Three accuracy principles in the data-visualization skill of Anthropic's Data Analyst plugin answer those questions. First, scales should be consistent across panels: when comparing multiple charts, use the same axis range. Second, when data is uncertain, the chart should show it with error bars, confidence intervals or ranges. Third, axes need labels, and the skill puts the reason bluntly: "Never make the reader guess what the numbers mean." The student would set one range for all three charts, add intervals around her estimates and label each axis, as the skill's line-chart pattern does:

```python
ax.set_xlabel('Date')
ax.set_ylabel('Value')
```